# Month-end runbook: cost by claude.ai project and cost code

This runbook is for Claude Enterprise organizations with access to project tags, which are labels such as `cost_code` = `CC-4410` that an organization sets on its claude.ai projects. It uses the Usage and Cost Analytics API, where grouping by project or project tag is in beta.

1. **Pull the detailed report.** Group the month's cost request by `claude_project_id` and `tags.claude_project[cost_code]`, and collect every page.
2. **Pull the control total.** Repeat the request with neither group-by value. One row comes back, covering the whole range.
3. **Compare.** Sum `amount` across all detailed rows. The sum should equal the control total, give or take rounding in the last few decimal places. Amounts are decimal strings in cents, so rows of $864, $500, $300 and $150 USD should meet a total of about `"181400.000000"`. Find the cause of any larger gap before going on.
4. **Produce the summaries.** For one total per cost code, drop `claude_project_id` from the grouping. For one total per project, drop `tags.claude_project[cost_code]` instead. When a department asks for only its own rows, add a project or project tag filter.
5. **Set aside the unassigned cost.** Rows with a `null` project are expected. They hold, for example, part of each claude.ai Research run's cost and most usage from before your organization could report by project.
6. **Archive the report.** Passing step 3 doesn't freeze the month. Totals for a project or tag value can still change afterward, and there is no set date on which they become final.
7. **Schedule a recheck.** Request the same month again later and compare it with the archived rows.